# Plate Reader and HPLC Fields Compared in ASM

The field classification guide in the instrument-data-to-allotrope skill (Bio-Research plugin, `anthropics/knowledge-work-plugins`) lists how common instrument fields translate into Allotrope Simple Model (ASM) fields. Its mappings are derived from the Benchling allotropy library, and the guide directs readers to the parser source code for their specific instrument when they need authoritative mappings. Two instrument types, the plate reader and chromatography (HPLC), are set side by side here.

| Instrument | Instrument field | ASM field |
|---|---|---|
| Plate reader | Well | `location_identifier` |
| Plate reader | Sample Type | `sample_role_type` |
| Plate reader | Plate ID | `container_identifier` |
| Plate reader | Absorbance/OD | `absorbance` |
| Plate reader | Fluorescence | `fluorescence` |
| HPLC | Sample ID | `sample_identifier` |
| HPLC | Injection Volume | `injection_volume` |
| HPLC | Retention Time | `retention_time` |
| HPLC | Peak Area | `peak_area` |
| HPLC | Peak Height | `peak_height` |
| HPLC | Column Temp | `column_oven_temperature` |
| HPLC | Flow Rate | `flow_rate` |

**What each list covers.** The plate reader mapping has five fields, covering the well, the plate, the sample type and two optical readings. The HPLC mapping has seven, among them a sample ID, two peak fields, retention time, and operating values such as flow rate and column temperature. No ASM field appears in both lists.

**What both share.** The guide's unit rule applies to either instrument. Only units explicitly present in the source data may be written to ASM. A value that arrives with no unit is given `(unitless)` as its unit, and domain knowledge is not to be used to guess one. An absorbance of 0.5 with no stated unit is therefore written this way:

```json
"absorbance": {"value": 0.5, "unit": "(unitless)"}
```